"Which value goes here, true or false?" asks an operator at a ferry company whose timetable agents have run on a Kubernetes cluster since release 0.15.0. He is filling in the copied server values file, `cma-server-values.yaml`, for 0.20.0.

When self-hosted Claude Managed Agents on Kubernetes is upgraded from 0.15.0 or earlier, `helm upgrade` requires the `earlierNames` setting in the server values file. The value follows the name of the server's Deployment:

- A Deployment named `cma-onprem` takes `true`.
- A Deployment named `cma-server` takes `false`.

His Deployment is called `cma-onprem`, so he writes:

```yaml
earlierNames: true
```

The line stays in the file for later upgrades, so he shouldn't treat it as one-time scaffolding. Choosing `true` also affects his runbooks: commands that refer to Kubernetes objects must use the earlier object names.